Release 0.20.0 is the cutoff for an extra step in self-hosted Claude Managed Agents restores. A backup taken on 0.20.0 or later can contain scheduled deployments and dynamic workflow runs that start again as soon as a server is up. With such a backup, stop schedules and workflows in the restored database before the server starts. A backup from any release before 0.20.0 doesn't need this step.